**Mixed team here: some Python, some Rust, some shell-only. Does each of us get a way to push a whole Skill folder to Claude?**

Each group has a helper for uploading an entire custom Skill directory:

- Python SDK: `files_from_dir()`
- Rust SDK: `Upload::from_dir()`
- CLI: `ant apply`

In Python, the helper is imported from `anthropic.lib`. This example uses it to upload a directory as a new version of an existing Skill:

```python
from anthropic.lib import files_from_dir

client = anthropic.Anthropic()

new_version = client.skills.versions.create(
    skill_id="skill_01AbCdEfGhIjKlMnOpQrStUv",
    files=files_from_dir("financial_skill"),
)
```

Without a helper, the alternatives are a zip archive or individual file objects.